**Q: I lead a QA team and saw the 80% figure for Medgate. So every kind of testing got 80% faster with Claude Code?**

No, the gains differed by type of testing. According to Anthropic's case study on the telemedicine provider Medgate, the 80% figure belongs to writing test cases, which became 80% faster during the three-month Claude Code pilot. API testing improved by 50%, UI testing by 30% and refactoring tests by 70%. The case study says these gains ensured that test coverage met medical device standards while significantly reducing manual effort. It also reports that refactoring cycles that once took days now complete in hours.